Priya's internal assistant uses the Python Claude Agent SDK and connects to several external tool servers over MCP (Model Context Protocol). To show a connection indicator in her interface, she reaches into underscore-prefixed attributes of the client object, and a reviewer flagged the code for depending on private details.

A public method does this job. Version 0.1.23 of the Python SDK added `get_mcp_status()` to `ClaudeSDKClient` for querying MCP server connection status without accessing private internals.

Priya makes sure her installation is recent enough:

```bash
pip install "claude-agent-sdk>=0.1.23"
```

She then deletes the code that reads private attributes and calls `get_mcp_status()` on her `ClaudeSDKClient` instance whenever the interface needs to display the connection status of her MCP servers.